**Masking one sentence seems friendlier than rejecting a whole message. Do Inference hooks offer a middle option?**

They don't. An AI security server for Claude Enterprise Inference hooks answers each governed request with one of two verdicts, allow or deny. Rewriting a prompt and redacting part of it are both unsupported. Letting a request through looks like this:

```json
{"action": "allow"}
```

When a message breaks your policy, the option you have is a deny. You can make it helpful by putting a specific reason in the verdict's `deny_reason` field, which appears in the blocked-by-policy message that the user sees. The user then removes the denied content from the conversation to continue.